The agent in a game studio's moderation tool tried to ban a player, and the server refused the call. The developer now plans to write her own rejection message so the agent learns what happened, and wonders whether her code could push the ban through anyway.

In Claude Managed Agents (beta), a custom tool is one that her application executes, and every call to it carries an `evaluated_permission` outcome. Under the `auto` policy, the server may allow a call, deny it, or ask. When the value is `deny`, the application skips the call. The agent gets a tool result stating that the call was denied, so it already knows the ban did not happen.

Her handler should therefore leave the ban function uncalled. Approving the call afterward does not work: a `user.tool_confirmation` for a call that the server denied under `auto` is rejected with a 400 error.